A dialysis provider's developer is building a tool that turns nurses' treatment notes into handoff summaries with the Claude API. The notes identify patients, so the project plan lists a hoped-for agreement that every prompt be discarded right after the reply, on top of the healthcare paperwork.

That extra item can come off the plan. For organizations handling protected health information (PHI), the arrangement to use on the Claude API is HIPAA readiness, and zero data retention (ZDR) is not needed alongside it. HIPAA readiness does not work by requiring immediate deletion. It applies a wider set of privacy and security safeguards than ZDR, namely encryption, access controls, and audit logging, which protect PHI throughout its lifecycle. The developer should pursue HIPAA readiness alone and check the feature eligibility table for the API features that it covers.